An education app has two audiences: tutors, who want to read how Claude approached a problem, and students, who should get only the answer. The developer planned to strip the reasoning text out herself for the student view.

The Python Agent SDK's `ThinkingConfig`, which controls extended thinking, handles this with an optional `display` field of type `ThinkingDisplay`. It decides whether thinking text is returned `"summarized"` or `"omitted"`. The `adaptive` and `enabled` variants accept it, while the `disabled` variant has only `type`.

```python
from claude_agent_sdk import ClaudeAgentOptions

tutor = ClaudeAgentOptions(thinking={"type": "adaptive", "display": "summarized"})
student = ClaudeAgentOptions(thinking={"type": "adaptive", "display": "omitted"})
```

On providers such as Amazon Bedrock and Google Cloud's Agent Platform, Claude Code doesn't pass `display` for earlier models it recognizes (Opus 4.6, Sonnet 4.6, Haiku 4.5 and earlier), which use their default.